No one skill controls how long it takes to get from a detected escape to an issued RFQ (request for quote) in Claude for Manufacturing, so Chain 5's escape-to-RFQ metric is segmented at the supplier-caused determination. After that point, the time up to the RFQ is assigned to `supplier-quote-request`. Before it, two skills share the segment: `root-cause-capa` accounts for investigation time, while detection and containment speed are owned by the skill that opens the window, `ncr-writeup`.